**When Claude Code removes a developer-set `BETA_TRACING_ENDPOINT`**

`BETA_TRACING_ENDPOINT` receives Claude Code's logs and traces while detailed beta tracing (a beta feature) is active. On v2.1.251 or later, Claude Code removes a developer-set value when a managed setting, applied by an administrator, decides where logs or traces go. Examples of such settings are a generic endpoint or credential, a logs or traces endpoint or credential, and an `otelHeadersHelper`. An endpoint or credential that covers metrics only leaves the developer's value in place. Sessions that export to the Enterprise Admin Console's collector aren't subject to these locking rules.